"Can I point it at a different file each time?" asks Maren, a technical writer who has inherited forty undocumented scripts. She wants Claude Code to read whichever script she names and write it up, without her pasting the code in.

Two slash command features combine to do that. In a Claude Code command file, `@path/to/file` includes a file's contents, and `$1` is the first positional argument the user passes. Written together as `@$1`, they include the contents of whatever path the user supplies. The example in the command-development skill of Anthropic's plugin-dev toolkit reads:

```markdown
---
description: Document file
argument-hint: [file-path]
---

Generate documentation for @$1
```

Here `argument-hint: [file-path]` records that the command expects a path. Maren invokes the command with a script's path after its name, and that script's contents are included in the prompt.